A member of a Claude Platform organization who loses access to every workspace except the ones with a manually assigned role is showing the effect of a demotion from admin or billing to user or developer. Consider an admin with a manually assigned role in a Staging workspace only: after demotion to developer, Staging remains available and automatic access to the others ends. Automatic access to all workspaces is what a user receives upon promotion to the organization admin or billing role.